**Duplicate calls to an async tool and how to absorb them**

A duplicate call occurs when Claude calls the same async tool again and doesn't use the late result, the delayed output of the earlier call. This is rare on the Claude API, but it matters when a second run would cost money or change something. In those cases, make the repeat safe: for example, return the job that is already running, or its stored result, and don't start the work again.